The BrowserStack plugin for Claude lists a set of test-management tools. The creation and recording tools are `createProjectOrFolder`, `createTestCase`, `createTestRun`, `createLCASteps` and `addTestResult`. Two tools retrieve plans: `getTestPlan` and `getSubTestPlan`. The listing tools are `listFolders`, `listSubTestPlans`, `listTestCaseTemplates`, `listTestCases` and `listTestIds`. All twelve appear in the tools list on the plugin's Claude marketplace page.